**`ant beta:bedrock:agents list` quits right away and mentions other credentials. Did it send anything?**

It sent nothing. The `beta:bedrock:*` commands in `ant`, the Claude Platform CLI, run only on Amazon Bedrock, where they go to `https://bedrock.{region}.amazonaws.com/anthropic`. When other credentials are in use, the command stops before making a request and names those credentials.

The fix is to remove the named credentials, for example `ANTHROPIC_API_KEY`, which takes precedence over Bedrock settings, and to set a region with `ANTHROPIC_BEDROCK_REGION` or `--bedrock-region`. `ant auth status` confirms what is active.

There is a single exception to the Bedrock-only rule: passing `--base-url` on the command line, together with credentials that are sent to that URL.